When many agents want the same web page, the site hosting it, known as the origin, could be hit again and again. The Claude marketplace listing for one web-reading plugin describes how it avoids that: reads resolve through a cache that is shared, so the popular page is served without hammering the origin. The plugin, and the shared cache behind it, is Lyrenth's.